Branch C is the part of the `smb-onboard` example file, in Anthropic's Small Business plugin, that deals with an owner whose tool has no native connector but connects through Zapier. It is illustrated with a made-up owner, Priya, who runs a two-truck HVAC repair company and is in her first session. Her primary headache is scheduling overload. Her field-service tool is ServiceTrade, which the example presents as lacking a native connector while being on Zapier.